**Thumbtack in Claude: An Overview**

Thumbtack is a plugin listed in the Claude marketplace. Its tagline, "Find and hire local pros in Claude", names two activities, finding and hiring, and places both inside Claude. A "pro", in the listing's vocabulary, is a home service professional, someone a person hires to do work on a home.

The stated purpose of the integration is to help users take action on home projects. The starting point is a question. A user can ask about three kinds of work: repairs, maintenance or improvements. From those questions the user gets matched with local pros.

Thumbtack describes its range in one sentence of the listing: "From leaky faucets to landscape design, we've got pros for every home project." The two examples mark out a span, with a plumbing repair at one end and outdoor design work at the other. The statement that there are pros for every home project is Thumbtack's own claim.

After the match come two further steps. According to the listing, users can browse recommendations and connect with the right pro. Thumbtack says that this makes it easier to go from project planning to hiring without leaving the conversation, so that the discussion of a project and the search for someone to carry it out happen in the same place.